**Retry and prefilled messages in Cowork web fetch**

Retry sends a failed message again. In a Cowork task on your computer, Claude asks before it fetches a link that is only in a message resent this way. Claude also asks about a link in a message whose text an app or a web address put in the message box, even if you edited the text before sending. Skip all approvals mode is the exception, fetching any link unprompted. This describes the latest Claude Desktop, not own-model-provider deployments; earlier versions and cloud tasks can differ, and not every account has the prompt.